Every Monday morning, a customer support supervisor named Beatriz wants a scheduled routine to run in her team's Slack channel with nobody there to start it. She has the relevant tool linked to her own Claude account and assumes that will be enough.

It won't be. In Claude Tag (beta), Anthropic's product for adding Claude to a Slack channel, personal connectors, the tools a user has connected to their own Claude account, don't run unattended. They serve requests that the person makes. Scheduled routines, and anything Claude starts on its own, use the connectors an admin attached to the channel. Anthropic's advice, from its September 24, 2026 announcement, is to use shared connectors for tools needed for unattended actions or for actions the entire channel relies on. Beatriz's routine needs an admin to attach the tool to the channel.